# Planning memo: a large-request pipeline on Claude Opus 5.5

**Question.** Our Java pipeline sends scanned engineering manuals to Claude Opus 5.5 and has been splitting them to stay below 32 MB per request. Procurement would like the bill to arrive through Google Cloud. What changed in October 2026?

**Request size.** On October 28, 2026, Anthropic lifted the maximum request size from 32 MB to 128 MB for two APIs: the Messages API and the Token Counting API. The increase was announced for the first-party Claude API. A 90 MB request, too large before that date, fits the new limit there.

**Billing route.** Claude Models on Google Cloud (Anthropic managed) launched on October 22, 2026. It is the Claude API, operated by Anthropic and reached through our own Google Cloud project. Access is controlled by Google Cloud IAM, and billing runs through Google Cloud Marketplace, which is what procurement asked for. Fast mode for Claude Opus 5.5 became available there on launch day.

**Open item.** The 128 MB announcement named only the first-party Claude API. We keep the splitting code until we have confirmed the limit on the Google Cloud offering.

**Client library.** Java SDK 3.0.0 came out on October 21, 2026 and sends API version `2026-10-21` by default. That API version was released the same day, alongside Python SDK 2.0.0, TypeScript SDK 1.0.0, C# SDK 13.0.0, Go SDK 2.0.0, PHP SDK 1.0.0, Ruby SDK 2.0.0, and `ant` CLI 2.0.0, which share that default. These releases also contain breaking changes that are independent of the API version, and their license is Apache 2.0 where earlier versions used the MIT License.

**Proposal.** Upgrade the SDK first, update our license inventory, and evaluate the platform move as a separate project.